Claude Fable 5 pricing on Claude Platform is quoted per million tokens (MTok). Base input and output rates, along with the prompt caching rates, are:

| Item | Price |
| :---- | :---- |
| Input | $10 / MTok |
| Output | $50 / MTok |
| 5-minute cache write | $12.50 / MTok |
| 1-hour cache write | $20 / MTok |
| Cache read | $1 / MTok |

Requests sent to Claude Fable 5 through the Batch API receive a 50% discount on both input and output.